`~/.claude/skills/` is a folder where you can save a Claude Code skill with no plugin involved, and a skill saved there is available in every project on your machine. The same independence applies to other component types: skills, subagents, hooks, and MCP servers all work on their own in Claude Code, without being packaged in a plugin.